**If I go through Google Cloud with the Anthropic managed offering, I still get the Claude Console, correct?**

Correct. Customers of Claude Models on Google Cloud (Anthropic managed) get access to the Claude Console, which is Anthropic's development environment for observing and managing agents with Claude. Its tools cover four areas. Developers can write prompts and configure agents, and they can run those agents on hosted environments. Teams can also monitor usage and costs, and manage access and security per workspace. Anthropic listed Console access as part of the Anthropic managed offering when it announced general availability on October 22, 2026.